**Q: New to the Claude Agent SDK in Python. Two things: can I see what's filling up the context window, and can I pick my own ID for a session?**

Version 0.1.52 of the Claude Agent SDK for Python added a feature for each. To see what occupies the context window, it added the `get_context_usage()` method to `ClaudeSDKClient`, the SDK's client class. That method queries context window usage by category.

For your second question, the release added a `session_id` option on `ClaudeAgentOptions`, the SDK's options object, for specifying custom session IDs. Note where each one lives: `get_context_usage()` is a method you call on the client, while `session_id` is an option you set. Both need version 0.1.52 or later.